Protected projects are claude.ai projects in the new projects experience that people can use only on a device they registered as trusted. An Admin API key isn't tied to a device, so a request to the beta project tag endpoints for such a project's tags returns `404`, the same error that a deleted project produces. The tags stay on the project, and no API reveals which projects are protected.